Claude Code, Anthropic's coding tool, reads a file named AGENTS.md when a project has no CLAUDE.md file. Both files hold a project's instructions, and AGENTS.md is read in place of the missing CLAUDE.md. The result is that projects already keeping their instructions in AGENTS.md work as they are. This behavior requires Claude Code 2.1.277 or later, or 2.1.281 or later in some setups, such as on Amazon Bedrock or with telemetry off.